A partner at a two-person architecture studio likes the idea of asking an assistant about the firm's books, but he worries that it might edit an invoice or alter an expense while answering a question.

The FreshBooks connector for Claude does not do that, because it is read-only. Its marketplace listing says that "it answers questions about your business, it doesn't make changes on your behalf." The financial data stays exactly where it is, in FreshBooks, and Claude's role is to help the user make sense of it faster. The tool names fit this description, since each one is a "get" or "list" operation, such as `accounting__get_invoice` or `accounting__list_expenses`. He can ask Claude about an invoice through the connector, and any correction to it has to be made outside the connector.